**Reviewing a pull request that adds `strict: true`**

*A teammate's PR adds `strict: true` to one of our Claude API tool definitions. I haven't seen that flag before. What does it switch on, and how is the data handled?*

That setting turns on strict tool use for the tool. Strict tool use runs on the same grammar pipeline as structured outputs, the feature that makes Claude's response follow a JSON schema.

Because the pipeline is shared, the zero data retention (ZDR) terms are shared too, and eligibility is qualified. Prompts and Claude's outputs are not stored. The JSON schema alone is cached, for up to 24 hours since it was last used. Restrictions apply to Covered Models, just as they do for structured outputs.